Running commands and changing files are split across separate built-in tools in Claude Code. A shell command in your environment goes through `Bash`, while native execution of PowerShell commands belongs to `PowerShell`, in setups where Claude Code offers that tool. A targeted change to a particular file is the job of `Edit`. Changing a cell in a Jupyter notebook has a dedicated tool called `NotebookEdit`.